A logistics-software vendor scripts its customer onboarding on Claude Platform. The script works in two steps: connect the storage bucket to the customer's workspace, then adjust the review setting in a later call. The first step is refused every time, so the script never reaches the second.

This happens to platforms that offer Enterprise Frontier Safeguards (EFS) to their customers. Anthropic refuses to attach a bucket or key to a workspace while Anthropic Human Review is still on for it, and in the vendor's script Human Review is still on at the moment of the first call.

The fix is to merge the steps. Using the Admin API, the vendor sends one request that sets both storage fields, so that attaching the bucket and turning off Human Review happen together.